**Questions and answers on running Clinical Trial Forecast**

Clinical Trial Forecast is a skill from anthropics/life-sciences that estimates a registered trial's chance of meeting its goal.

*Which computers can run it?*
It requires Claude Science on Linux, plus Python 3 with numpy, scipy and pandas. Windows is not supported and macOS is untested. Delegation has to be switched on in the session settings menu.

*Why would a run miss a file?*
Symbolic links and hidden files are ignored, so files have to be copied into the run folder. The folder's full path is limited to letters, digits and `. _ - /`.

*Can one run folder serve two trials?*
Each trial needs a new folder, because a run picks up from whatever is already in `outputs/`.

*What do the project's custom instructions tell Claude to do?*
The README has users paste a note into a Claude Science project. Within that project, it directs Claude to have a sub-agent perform every helper step from the workflow script, and to go through the phases without asking questions. Sub-agents are to reach files by absolute path only. Claude is to stop only processes that it started, by PID, and never with `pkill -f` or `killall`. An agent whose first message begins "HOW THIS STEP IS RUN HERE" is a helper sub-agent and follows that message instead.

*What do the last two phases do, and can the final one be skipped?*
Phase 4 (Model) builds a Monte Carlo simulation for a critic to review. Phase 5 (Report) writes the report, then checks and corrects each headline claim. Adding `Stop after phase: 4` under RUN SETTINGS in the request omits the report. The result is then read from `pts_overall` (probability of technical success) in `outputs/work/project/sim/results.json`.